The finance team at a manufacturer keeps its figures in SAP and in an Oracle system, both running on the company's own premises, plus a custom application written years ago. Kenji, a financial analyst, exports spreadsheets from each one and pastes pieces into Claude whenever he has a question.

Desktop extensions give Claude Desktop a direct route instead. Each one is an installable package that runs a Model Context Protocol (MCP) server, a program connecting Claude to a data source or tool, locally on the user's machine. Desktop extensions can connect to on-premises systems such as SAP, Oracle and custom applications. They can also query private databases and APIs without VPN configuration. For Kenji, the step to take is getting an extension for those systems installed in Claude Desktop so the exports are no longer needed.